**Q: Is the FHIR skill in Claude Code meant for clinicians, or for people writing software? My job is mostly converting existing health data into FHIR.**

The FHIR Developer agent skill for Claude Code is designed for healthcare software developers and integrators, and your job is one of its intended uses. It is aimed at people who need to do any of these without writing code from scratch:

- build FHIR-compliant REST APIs
- convert healthcare data to FHIR format
- implement clinical data validation

The skill supports that work by giving Claude Code specialized knowledge of HL7 FHIR R4, a standard for healthcare data exchange.